A game studio's build engineer, Tomás, suspects that Claude Tag is on in a Slack channel because of a setting on that channel itself. He wants the identifier recorded for that level so he can note it in a ticket.

The `anthropic_beta_claude_tag_slack_channel` resource in Anthropic's public beta Terraform provider exposes it. Its read-only `sources` attribute reports the settings level each setting comes from. Under `sources.enabled`, `sources.environment_id` and `sources.guest_policy`, the `slack_channel` level has a single attribute, `slack_channel_id`. It is a read-only String holding the channel's identifier, and it starts with `slch_`.

```
sources.enabled.slack_channel.slack_channel_id
sources.environment_id.slack_channel.slack_channel_id
sources.guest_policy.slack_channel.slack_channel_id
```

Tomás reads the first path, since `enabled` is the setting for whether Claude is on. The value he gets is a `slch_` identifier, which differs from the Slack identifier starting with `C` or `G`, such as `C0456EFGH`, that he wrote in `slack.channel_id`.